**Apollo Research's pilot on Claude Code auto mode**

Apollo Research is a UK-based AI safety startup that worked with Anthropic on a two-week red-teaming pilot, meaning a deliberate effort to attack a system and find its failures. The target was Claude Code's auto mode, which routes each tool call through a classifier in place of permission prompts. Apollo injected synthetic attacks into real coding trajectories. The pilot used three datasets, covering broad failures, data exfiltration, and safety-related threats. Anthropic described the work in August 2026.